Orders at an online print shop come in through a Claude API assistant, and the developer has piled up cleanup code for bad inputs: copy counts sent as text, a "rush" field that the schema never defined, and paper stocks that the shop doesn't list. Each symptom has its own fix in the tool definition.

- **Wrong parameter types** likely come from an ambiguous schema. Add `strict: true` or add `input_examples`.
- **A parameter that doesn't exist in the schema** likely comes from over-generation without strict mode. Add `strict: true`.
- **Values outside an enum**, the fixed list of allowed choices, likely come from missing strict mode or an enum that is too large. Shrink the enum or add `input_examples` showing valid choices.

One condition governs the first two: `strict: true` applies only if the tool's schema is in the supported subset of JSON Schema.